**Finding which workspaces a telemetry destination has (Go)**

To find the workspaces of an organization telemetry destination, a client calls GET /v1/organizations/telemetry_destinations/{destination_id}/workspaces. In the Anthropic Go SDK, the response to that request arrives as `*pagination.PageCursor[anthropic.BetaTelemetryDestinationWorkspace]`. The beta method that makes the call is `List` on `client.Beta.Organization.TelemetryDestinations.Workspaces`, and it expects the destination ID after the context, followed by a value of type `anthropic.BetaOrganizationTelemetryDestinationWorkspaceListParams`.

```go
var params anthropic.BetaOrganizationTelemetryDestinationWorkspaceListParams
page, err := client.Beta.Organization.TelemetryDestinations.Workspaces.List(ctx, destinationID, params)
// page: *pagination.PageCursor[anthropic.BetaTelemetryDestinationWorkspace]
```